Can Claude Fable 5.1 write a 200k-token response in one go? Its synchronous Messages API limit is 128K output tokens, and it is not among the models listed for the larger batch limit. Output of up to 300k tokens is a beta capability of the Message Batches API for Claude Haiku 5.5, three Sonnet models (Claude Sonnet 5.5, 5 and 4.6) and five Opus models (Claude Opus 5.5, 5, 4.8, 4.7 and 4.6). Those models reach it through the beta header `output-300k-2026-03-24`.